The pre-meeting template in Anthropic's Claude for Financial Advisors plugin is the file `skills/pre-meeting/templates/pre-meeting-template.md`. It sets out the layout of the client review prep document that the `/pre-meeting` skill builds for an advisor. The template is divided into numbered sections, and the final four are 5. Planning Opportunities, 6. Proposed Agenda, 7. Talking Points & Anticipated Questions, and 8. Action Items.